New campaigns, ad sets and ads start paused or as drafts, and every change to an ad account comes with a request from Claude for the user's confirmation. These two rules are stated on the claude.com marketplace listing for Windsor.ai for Paid Media, the plugin that edits Google Ads, Meta Ads, LinkedIn Ads, TikTok Ads, Microsoft Ads and Amazon Ads accounts from a chat.